**Q: So the Sentry triage quickstart runs on a timer, and I don't have to keep a host process of my own running for it. Correct?**

Correct. Managed Agents: Sentry, in Anthropic's claude-quickstarts repository, is a scheduled Sentry triage agent built on Claude Managed Agents. Its deployment starts a session on a cron schedule with no host process. The project demonstrates two more things. One is Sentry's Agent Plugin, used for guided setup. The other is a refreshable MCP OAuth credential that is persisted in a vault and used for issue triage and Seer root-cause analysis.